The task budget is the Claude Platform feature for guiding a tool-using turn from start to finish. It hands Claude a target for the turn. On the Claude API, a turn covers the entire tool loop: the request that produces the first tool call, every request that returns tool results, and the one in which Claude gives its full response. By contrast, `max_tokens` applies to each request and does not bound the turn.